Broad AWS permissions reach into an Enterprise Frontier Safeguards (EFS) bucket. A person in the same account with wide S3 and KMS rights, or with the ability to create IAM roles, is able to cut off Anthropic's access, delete files, and read file metadata, review files and transcripts. Files removed by lifecycle expiry leave no trace in the delete record described here. For deletes that a role performs, each entry names the role and its source identity once CloudTrail data events are enabled for the bucket.